**The key policy wants something called a compartment ID and I've never seen one. Where in Claude Platform on AWS is it hiding?**

It's on the Data retention page of the Claude Console, at platform.claude.com/data-controls/retention. Choose your workspace from the dropdown menu at the top of that page, find **Encryption key**, and copy the value labeled **Compartment ID**.

The Get Workspace endpoint gives you the same value in its `compartment_id` field.

You need it when setting up a customer-managed encryption key (CMEK), because the sample AWS KMS key policy has a `<COMPARTMENT_UUID>` placeholder that takes this ID. It differs from the workspace ID, which starts with `wrkspc_`.